**Combining prompt caching and programmatic tool calling**

Prompt caching comes first when cutting the cost of a tool-heavy Claude API workflow, because it takes one line of Python:

```python
TOOLS[-1]["cache_control"] = {"type": "ephemeral"}
```

Programmatic tool calling, where Claude's script receives the tool results, is tested second: run some usual traffic with and without `allowed_callers` (the field marking tools the script may call) and compare billed input tokens. In a September 2026 Claude Academy demo on claude-sonnet-5, caching 14 tool definitions totaling 3,305 tokens cut total input cost for eight questions from $0.0554 to $0.0154. Newer models may differ.